Ceviche MCP exposes five tools to Claude: `aggregate`, `describe`, `fetch`, `search` and `whoami`. The plugin is listed in the Claude marketplace and connects Claude to a team's books in Ceviche, the finance operations platform for venture funds and fund administrators. All five tools are read-only.